**Explaining a variance or tying out an account with Claude**

To break a financial variance into its drivers and get a narrative explanation plus waterfall analysis, type `/variance-analysis` in a Claude chat. To check general ledger balances against a subledger, a bank statement, or third-party data, type `/reconciliation` instead. Each command runs a skill, which is a written procedure for a single task, and both belong to the Finance plugin, so that plugin has to be added before they can be used.